At least 30 events per group is the rule of thumb for basic reliability when proportions are compared, and spotting an effect as small as a 1% change in conversion rate may take thousands of observations in each group. A significant p-value does not rescue a small sample, whose results remain unreliable. These cautions come from the statistical-analysis skill of the Data Analyst plugin in anthropics/knowledge-work-plugins, which also directs Claude to state plainly when the sample is small and its power to detect effects is limited.